Leaving the **Client secret** field empty in a Google MCP server's entry causes a failure that comes late: the user's browser sign-in still succeeds. Google's token endpoint requires the secret even for a **Desktop app** OAuth client. To repair the entry in Claude Desktop on third-party inference, an administrator fills in the secret belonging to the client in **Client ID** and makes sure that **Authorization server** is `["https://accounts.google.com"]`. The message that marks this case in `main.log` on the user's device is `client_secret is missing`.